**Why prompting for quotes raises cost**

Asking Claude in a prompt to back up its answers with references often means that it must reproduce whole quotes from the documents. Each quoted passage is generated as output, so output tokens go up and the cost goes up with them. Developers who want references without relying on that prompting method can use the Claude API's built-in citations feature, offered as an alternative to prompt-based techniques. It is turned on per document with `"citations": {"enabled": True}` and works on all current Claude models.